Keeping security-critical logic on the server, stabilizing the order of delegates and events, and making upgrade drift easier to isolate are three stated goals for structuring an iOS app on the Zoom Meeting SDK. The Zoom plugin for Claude offers them as its case for separating the UIKit/SwiftUI app, meeting orchestration, the SDK adapter and the backend signature/token service. They are listed under the heading "Why this split" in the iOS architecture guide of the plugin's Meeting SDK skill, a partner-built contribution to the anthropics/knowledge-work-plugins repository.